Before each nightly batch, the developer of a catalog-translation pipeline for an auto-parts wholesaler copies one bucket's state from a browser tab into a log. She has the destination's ID and would like Python to do it.

Customer-owned storage in Enterprise Frontier Safeguards (EFS, in beta) exposes this through the Admin API for Amazon S3 buckets. The Python SDK fetches a single storage destination by ID:

```python
client = anthropic.Anthropic()

storage = client.beta.organization.external_storage.retrieve(
    "estrg_01SDCCSbTxrXDpWc1phhtcfK"
)

print(f"status: {storage.status.type}")
```

She swaps in her own ID. The printed `storage.status.type` is the lifecycle state, one of `pending_configuration`, `available`, `active`, or `draining`. The request authenticates with the same credentials that were used to set up customer-owned storage.